**Adjacent data does not stand in for the event**

Sensor data that lies next to an event is not a record of the event itself, and Claude is instructed not to treat it as one. When no sensor export is available, or when the export fails to cover the event window, the required response is to state that gap. Anthropic's Claude for Manufacturing plugin sets this rule in its `inspection-to-capa` skill, which runs the corrective-action workflow from an inspection finding to a customer pack.